At a car workshop, an assistant reads inquiries that anyone can send through the website while holding the shop's internal parts pricing in the same conversation. It also opens links, and the developer wonders whether a crafted inquiry could carry the pricing out.

That mix of untrusted input and sensitive data is where Claude Platform's web fetch tool poses data exfiltration risk. Four responses are available:

- Disable web fetch entirely.
- Set `allowed_domains` to restrict fetching to known safe domains, such as the manufacturers' sites.
- Set `max_uses` to cap fetches per turn. A turn resumed with a resumption token under Resumable Messages (beta) can exceed it, and Managed Agents do not offer it.
- Set `url_sources` so that client-side tool results, the output of tools that the application runs, stop counting as a source of fetchable URLs.

The tool is meant for trusted environments or non-sensitive data.